A green check on a pull request convinced a bike-share company's engineer that the change to their rider-support agent was safe. After the merge, the real run refused to go ahead because someone had edited the agent in the Claude Console.

The pull request job ran this `ant` CLI command:

```bash
ant apply --dry-run .
```

`ant apply` (CLI 1.30.0 or later) creates and updates Claude API resources from files. With `--dry-run` it prints the plan and exits, applying nothing and leaving the lockfile, `claude-lock.json`, unwritten. That makes it the right command for pull requests, where reviewers want to see which resources would be created or updated.

Its exit status isn't a verdict, though. The dry run is informational only and exits 0 even when the plan is blocked. Reviewers have to read the output, where a blocked plan ends with `This plan cannot be applied:` and the reason.